The build-connector skill in Anthropic's Small Business plugin applies a strict test to Zapier results. A listing for the app is not enough: Claude is told to check for the specific trigger or action that the business owner's use case needs. An app that is on Zapier but lacks that one action does not count as a match. In that situation the skill's discovery file has Claude say so plainly and continue to the search for a documented API.